# Worked example: Claude Code refuses to send a claude.ai login

Priya signs in to Claude Code with her claude.ai account. One morning her prompt is refused with this message:

```text
Your organization's settings need an update. Ask your administrator to fix the API key helper configuration.
```

This is one of three messages that mean Claude Code refused the request and didn't send the user's claude.ai login. This one calls for the administrator, who has to fix the API key helper configuration. To tell the administrator which managed sources her machine has, Priya runs `/status` at the Claude Code prompt and copies the `Setting sources` line into her ticket. Her output also includes a `Skipped sources` line, so she copies that too. A `Partly applied sources` line, if one appeared, would belong in the ticket as well.

Her teammate Tom sees a different message from the same family:

```text
Couldn't load your organization's settings. Check your connection, then restart Claude Code.
```

Tom checks his connection and restarts Claude Code. He needs to tell the administrator only if the message comes back after the restart.

The third message asks for a restart and nothing else:

```text
Restart Claude Code to finish signing in.
```

A colleague on an older build would see none of these three wordings for a refused prompt or file upload. Before v2.1.315, Claude Code printed one message in those cases, and it began `Claude Code didn't send your claude.ai login`.